`pip install`, `npm install` and `go get` each need only one run to set up the Anthropic SDK's client-side MCP helpers, which convert between Model Context Protocol (MCP) types and Claude API types. The Python command requires Python 3.10 or later. C# differs, with two `dotnet add package` runs.

```bash
# Python
pip install "anthropic[mcp]"

# TypeScript
npm install @anthropic-ai/sdk @modelcontextprotocol/sdk

# Go
go get github.com/anthropics/anthropic-sdk-go/v2/mcp

# C#
dotnet add package Anthropic.Mcp
dotnet add package ModelContextProtocol
```